**Q: We planned on Claude Managed Agents, but the platform we deploy on doesn't support it. What do we build on instead?**

Use the Messages API with tool use. That is the alternative on platforms without Managed Agents support, and the Messages API is the surface on which custom agent loops are built.

The difference is in who runs the agent. Claude Managed Agents (beta) offers server-managed stateful agents: Anthropic hosts tool execution, agent configs are persistent, and each session gets its own sandbox. With the Messages API, the agent loop is custom code that you write. The `claude-api` skill, bundled with Claude Code, documents both surfaces, including which platforms support Managed Agents.